Personal Finance in Claude, announced by Anthropic in November 2026, lets a user securely connect bank and card accounts and then put questions about their money to Claude in their own words. The connection is read-only. Personal Finance can't move the user's money, manage it, or invest it.